**Wiping the Claude Tag side of a channel only**

People can keep their Slack channel and every message in it while Claude Tag's settings, sessions, and memory for that channel are deleted. An organization owner can do this in claude.ai. Code at a Claude Enterprise organization gets an identical, equally irreversible result by sending the channel's `slch_` ID to the Remove Slack Channel endpoint of the beta Claude Tag API. Nothing on the Slack side gets deleted, archived, or edited by that request.